Compliance API session transcripts cover only some Claude Code sessions. Sessions authenticated with a Claude Console Developer API key are not captured. Neither are sessions run through a third-party cloud platform: Amazon Bedrock, Google Cloud, or Microsoft Foundry. Claude Code cloud sessions, which run on cloud infrastructure instead of the user's machine, are also left out, and that group includes Claude Code cloud scheduled tasks (formerly routines). A cloud session is captured only when it belongs to a project in the new projects experience, where coverage is in beta.